Rahul, a network engineer at a telecom company, wants sandboxes on his dual-stack Kubernetes cluster to reach an internal service that has only an IPv6 address. He has spent an hour searching the chart's settings for a switch that allows outbound IPv6.

He can stop looking. In the cma-sandboxes Helm chart, from the Kubernetes recipe in the anthropics/anthropic-cli repository, IPv6 egress (outbound traffic over IPv6) stays closed, and no setting opens it. The values `egress.clusterCIDRs` and `egress.clusterIsPrivate` do not change this: they govern a different check, under which the chart refuses to install while the first is empty unless the second is true.

Guessing at an undocumented key is no use, because `values.yaml` documents every setting the chart has. Rahul should plan on the basis that sandboxes installed by this chart cannot make outbound IPv6 connections.